Under SEP-2596 (created 2026-04-17, Final), a Model Context Protocol (MCP) deprecation SEP that reaches Final status schedules the deprecation without yet putting it into effect. At that stage the related changes land in the draft specification, which lives in `schema/draft/` and `docs/specification/draft/`. The feature's state changes to Deprecated later, when the revision that carries those changes is released as Current under the versioning guide. The minimum deprecation window, the months the feature must remain Deprecated before it can be removed, is counted from that release.